The end-to-end test for a Claude Code self-hosted environment is a CI smoke test that verifies a runner image before the image is promoted. A runner is the program that executes Claude Code cloud sessions on hosts inside the organization's network, much like a self-hosted CI runner. The check belongs ahead of promotion, so an image is verified first and promoted afterward. Self-hosted environments are in public beta on Team and Enterprise plans and are off by default.